Two engineers at a real-estate listing site disagree about why their description writer authenticates differently on a laptop than in staging. Both machines run the same code, but their environments differ, and the Anthropic SDK chooses its Claude API credential by checking five places in a fixed order. It stops at the first one that yields a credential:

1. Arguments passed to the client constructor.
2. `ANTHROPIC_API_KEY` or `ANTHROPIC_AUTH_TOKEN`.
3. A profile named explicitly with `ANTHROPIC_PROFILE`.
4. The environment variables for Workload Identity Federation, which exchanges an identity provider's JWT for a short-lived Anthropic token.
5. The implicit active profile.

If staging has only the federation variables, it uses federation. A laptop that also exports `ANTHROPIC_PROFILE` uses that profile instead, because tier three comes before tier four. Running `ant auth status` on each machine shows which credential won.